**Q: If I raise my coding agent's `max_tokens` from 16,384 to 64,000 on the Claude API, won't each solved task get more expensive?**

It didn't in Anthropic's internal repository-task benchmark. Each model got one attempt per task at its default Messages API effort, with costs at list prices. The `max_tokens` value caps one response.

| Model | `max_tokens` | Attempts cut off | Solved | Cost per solved task |
| --- | --- | --- | --- | --- |
| Claude Opus 5.5 | 16,384 | 25% | 57.6% | $5.38 USD |
| Claude Opus 5.5 | 64,000 | 0% | 75.6% | $5.38 USD |
| Claude Fable 5.2 | 16,384 | 85% | 20.3% | $27.96 USD |
| Claude Fable 5.2 | 64,000 | 2% | 77.4% | $24.42 USD |

The 16,384 rows average two runs and the 64,000 rows are single runs. Compare caps within each model, since the models were measured separately.